Cite-then-fetch names the Claude Platform combination of the web search tool and the web fetch tool. Claude runs a search, which supplies candidate URLs, and inspects the snippets that come back. It picks the two or three results that actually look relevant and fetches full page content for those alone. The point of this ordering is to avoid fetching everything upfront.